The Dext connector for Claude, a read-only integration for accounting and bookkeeping firms, includes a set of client, practice and account tools. Their names are `check_account_config`, `client_access`, `client_list`, `client_managers`, `client_users`, `colleague_time_spent`, `get_client_activity`, `get_client_stats`, `organisations`, `practice_users`, `list_checks`, `list_flows`, `list_insights` and `submit_feedback`. These fourteen tools appear in the connector's marketplace listing along with its tax and ledger tools.